Priya writes Rust services for a logistics firm. A colleague built a small Node.js program that looks up shipment status, and she wants a terminal chatbot that can call it. Her laptop's Rust toolchain has not been updated in a long while, so she wants to know what to prepare.

The colleague's program is a Model Context Protocol (MCP) server, so the fitting guide is the Rust version of the MCP tutorial "Build an MCP client" (docs version 2026-07-28). It builds an LLM-powered chatbot client that connects to MCP servers. It has three requirements:

- Rust and Cargo 1.88 or newer
- An Anthropic API key for Claude
- An MCP server to connect to, which can be Python, Node.js, or an executable

The Node.js server meets the third requirement as it is. Priya needs to bring Rust and Cargo up to at least 1.88 and obtain an API key.